Readers of an answer often want to know where its information originated. A research assistant built on the Claude API, for example, is more useful when Claude can point to the origin of what it reports. Anthropic addressed that need on January 23, 2025, by launching a source attribution capability named citations. That day's release also let the Messages API accept both custom content documents and plain text documents.